"Hand off to Claude Code" is a menu option in Claude Design, Claude's tool for designs and interactive prototypes. It is found in the menu under the design's name, and it is the way to build that design in a codebase. Claude Code then continues from the existing design work, so it doesn't have to start over from a screenshot.